**I'm reading the C++ config loader in the Zoom plugin's Linux transcription bot guide. If I leave the retry variables unset, I assume the bot ends up with zero retries?**

No. The guide's example `loadConfig()` function has fallbacks: 5 join retry attempts, a 60000 ms retry interval, and the bot name "Transcription Bot". It reads each setting with `getenv()` into a `BotConfig` struct using the pattern `getenv("NAME") ?: "default"`. The `uint64_t` meeting number is parsed with `std::stoull`, and the two retry settings with `atoi`.

```cpp
BotConfig loadConfig() {
    BotConfig cfg;
    cfg.client_id = getenv("ZOOM_CLIENT_ID") ?: "";
    cfg.client_secret = getenv("ZOOM_CLIENT_SECRET") ?: "";
    cfg.meeting_number = std::stoull(getenv("ZOOM_MEETING_NUMBER") ?: "0");
    cfg.meeting_password = getenv("ZOOM_MEETING_PASSWORD") ?: "";
    cfg.bot_name = getenv("BOT_NAME") ?: "Transcription Bot";
    cfg.join_retry_attempts = atoi(getenv("BOT_JOIN_RETRY_ATTEMPTS") ?: "5");
    cfg.join_retry_interval_ms = atoi(getenv("BOT_JOIN_RETRY_INTERVAL_MS") ?: "60000");
    return cfg;
}
```

The client ID, client secret and meeting password fall back to empty strings, and the meeting number falls back to 0.